A comics publisher checks lettering and panel order by sending proof PDFs to the Claude API. The prototype ran on `claude-haiku-5-5`, and the team plans a move to `claude-opus-5-6`. The developer worries that each page's artwork will be allowed a larger token count after the switch and starts building a lookup table by model.

No table is needed for that ceiling. With PDF support, the image of a page uses at most 1,568 visual tokens on every Claude model, including both of these. The API fits PDF page images within the limits of the Standard resolution tier, which is why the maximum is the same everywhere.

A 24-page proof thus needs no more than 37,632 visual tokens for its page images. Extracted text is counted on top of that, typically 1,500–3,000 tokens per page depending on density.